**Can an official get around Anthropic's subpoena-or-warrant requirement just by calling a request urgent?**

Anthropic's emergency exception turns on what Anthropic itself believes, and it has two conditions that must both hold. First, Anthropic must believe there is an emergency that may result in imminent physical harm or death. Second, it must believe that providing the information without delay may avert that emergency. A request that meets only one of these conditions falls outside the exception. In that case the normal rule applies: Anthropic discloses customer or end-user information to a government only in accordance with valid legal process, such as a validly issued subpoena or warrant.